# Comparison: One Claude Streaming Core, Three Kinds of Application

A command-line helper, a browser chat and a tool-using agent can all start from the same few lines of the Claude API's TypeScript SDK. In this code, `show` is the application's own display function:

```typescript
const stream = client.messages.stream({
  model: "claude-opus-5-6",
  max_tokens: 64000,
  messages: [{ role: "user", content: "Explain how tides work" }],
});

stream.on("text", (delta) => show(delta));
const message = await stream.finalMessage();
```

Two SDK features do the shared work. `stream.on("text", ...)` passes each new fragment as a bare string, which is simpler than picking text out of `content_block_delta` events manually. `finalMessage()` returns the full `Anthropic.Message`. It manages the completion, error and abort states itself, so none of the three applications should build a `new Promise()` around `.on()` events.

| Application | How text is shown | What `message` is used for |
| --- | --- | --- |
| Command-line helper | `process.stdout.write(delta)` flushes it for immediate display | Access to the whole reply |
| Browser chat | A few tokens are buffered, then rendered together | Access to the whole reply |
| Tool-using agent | Either way, depending on its interface | The turn that the tool-use loop works from |

The first two rows differ because of where the text lands. A terminal benefits from seeing each fragment at once. A web page pays for every render with a DOM update, so grouping a few tokens is worth considering there.

The third row differs in control flow. When the developer writes the agentic loop personally, the `stream()` and `finalMessage()` pair goes inside the tool-use loop. That arrangement is known as the Streaming Manual Loop.